Chat and Claude Cowork share a home, according to Anthropic's claude.com changelog entry of July 7, 2026. In practice, the projects and artifacts a user has from Chat and the ones from Cowork appear in one place. Anthropic included the change in the Beta-labeled entry that announced Cowork's availability on web and mobile.